The Accessibility group in Claude Desktop's Settings was added for third-party (3P) deployments in v18.19841.1 (2026-12-01). It brought two options. Popups can be made to stay on screen until the user closes them. Dynamic conversations can be turned off, which keeps every message of a long chat on the page.